A five-person startup has just moved to a Team plan. Their frontend lead, Jamal, wants to start a task at his desk and finish directing it from his tablet at home. Claude Code's Remote Control fits, because Claude keeps running on his machine while claude.ai/code or the Claude app acts as a window into the session. His first try returns "Remote Control is disabled by your organization's policy".

Nobody at the startup blocked anything. Remote Control is off by default on Team and Enterprise plans. An Owner enables it by visiting claude.ai/admin-settings/claude-code and turning on the **Remote Control** toggle, which is a server-side organization setting. The toggle won't help if the error mentions `disableRemoteControl`, and an Owner who sees a Zero Data Retention banner in those settings can't turn Remote Control on.